**The `/live_meetings/{meetingId}` prefix**

`/live_meetings/{meetingId}` is the path prefix the Zoom Meetings API uses for actions on a running meeting. The Zoom plugin's endpoint inventory in anthropics/knowledge-work-plugins lists three such operations under the In-Meeting Features tag. One performs in-meeting controls, and two act on a single live meeting message identified by `{messageId}`.

```
PATCH  /live_meetings/{meetingId}/events                     inMeetingControl
PATCH  /live_meetings/{meetingId}/chat/messages/{messageId}  updateMeetingChatMessageById
DELETE /live_meetings/{meetingId}/chat/messages/{messageId}  deleteMeetingChatMessageById
```

On the chat path, `PATCH` updates the message and `DELETE` removes it. The right-hand column shows operation IDs.